An owner searching Claude Console (`platform.claude.com`) for the top of a Claude Enterprise tenant won't find it, and should go to **Organization settings** in claude.ai to create a Compliance Access Key. The organization missing from the Console is the tenant's single parent organization. It runs no workloads and has neither Admin API keys nor Claude API keys; its job is to centralize SSO, SCIM and identity for the workload organizations beneath it, known as linked organizations.